Content creation and copywriting ranked second among categories in Anthropic's May 2026 sample of Claude Cowork sessions, with 16.4%. That was less than half the 33.4% taken by business process and operations. Anthropic described the category as synthesis-intensive business communications work, such as producing drafts, slide decks, posts and proposals, and said these tasks cross roles including marketing, communications, business development and project management.